**When a policy redraft mentions configuration, and when it doesn't**

Redrafting a policy depends on knowing what is in the policy library and who owns each policy. Both are stored in `~/.claude/plugins/config/claude-for-legal/regulatory-legal/CLAUDE.md`. A needed value that is blank or left as `[PLACEHOLDER]` triggers a fallback, while filled-in values mean Claude is instructed to make no remark about configuration at all. The skill that handles its settings this way is `/policy-redraft`, from the regulatory-legal plugin in Anthropic's claude-for-legal GitHub repository.